**Why a plain WebSocket listener still needs certificates in an MCP tunnel**

Port `:8080` on the MCP tunnel proxy speaks plain WebSocket, yet the Docker Compose install still calls for a CA and a server certificate. The certificates are used one layer in: a TLS handshake runs within the WebSocket stream itself, and Anthropic checks it against the CA that you registered in the Claude Console. Claude Platform's MCP tunnels, which are in research preview, call this nested handshake inner TLS.